Suppose you want documentation refreshed every day from the pull requests that shipped, with a summary sent to a Slack channel. In Claude Code you write that wish in plain language after the `/schedule` command, and it becomes a job that runs in the cloud:

```
/schedule a daily job that looks at all PRs shipped since yesterday and updates our docs based on the changes. Use the Slack MCP to message #docs-update with the changes
```

The frequency, the task and the Slack destination all sit in ordinary sentences. An organization's policy may block scheduled cloud jobs, which start out disabled.